Turning a dotted proxy field into Helm YAML for the Claude Enterprise MCP tunnel stack means one level of indentation per dot. `upstream.tls.ca_file`, for instance, becomes `ca_file` inside `tls` inside `upstream`. If `upstream` is already present, new lines such as `allowed_ips` join it, because a second `upstream` key must not be created. The CA bundle behind `ca_file` reaches the container through `gateway.extraVolumes` and `gateway.extraVolumeMounts`. All of these `mcp-proxy` fields sit under `gateway.config` in `values.yaml`.

```yaml
gateway:
  config:
    upstream:
      tls:
        include_system_cas: true
```